Suppose a user has knee pain, a doctor has recommended strengthening the surrounding muscles, and the routine must be scannable on a phone. Those details are the problem being worked on, the limitations or goals, and the helpful format, and all of them belong in the request to Claude. Adding "Save this to my Notes app as 'Knee Strengthening Routine'" sets the note's title. Claude saves it through the "Read and Write Apple Notes" extension in the Mac desktop app. A doctor or physical therapist should see the routine before the user starts it.